The typical flow of "Native Meeting SDK Multi-Platform Delivery," a use case in the partner-built Zoom plugin for Claude, ends with a fifth step: "Track contradictions between wrapper docs, package artifacts, and API references." It follows the steps on server-side signing and role policy, baseline validation, custom UI and per-platform upgrade checks, and it names three kinds of material to compare.